**The `usage` object and compaction in Claude Desktop on 3P**

The `usage` object is the provider's token report, and an LLM gateway for Claude Desktop on 3P (third-party) must return it unchanged on every response. That includes `cache_creation_input_tokens` and `cache_read_input_tokens`. The session counts the conversation's tokens from the `usage` of the latest response, which affects when it compacts. With the cache fields missing, the session undercounts, and requests reach the provider's limit before the session compacts.